When a .NET project calls Claude through a cloud provider, its platform support comes from a dedicated NuGet package of the Anthropic C# SDK. The platforms map to packages as follows.

| Platform | NuGet package | Note |
| --- | --- | --- |
| Microsoft Foundry | `Anthropic.Foundry` | |
| Claude Platform on AWS | `Anthropic.Aws` | Beta |
| Amazon Bedrock | `Anthropic.Bedrock` | |
| Claude Models on Google Cloud (Anthropic managed) | `Anthropic.GoogleCloud` | Client in beta |
| Claude Models on Google Cloud (Google managed) | `Anthropic.Vertex` | |

Two rows carry a beta note: the Claude Platform on AWS support and the client for the Anthropic-managed Google Cloud offering.